**Observability loops in Anthropic's Claude Tag deployment**

Observability loops are recurring Claude Tag tasks that monitor the pipelines and dashboards of Anthropic's data team. If a pipeline fails, Claude starts investigating, drafts a fix, and pings the person on call. If a KPI moves unexpectedly, Claude provides likely explanations, such as a holiday effect or an upstream data change, and checks them before anyone opens a dashboard. The team listed these loops in its August 13, 2026 article on data analytics in Slack.